**Q: Writing up our three-arm preserved-thinking results for the Claude API. Which numbers go in, and why would there be only two drop counts for three arms?**

Report these side by side, separately for each traffic class rather than as one blended total:

- the three eval scores: Arm 1 (today's harness), Arm 2 (the same harness with `drop_block`) and Arm 3 (the fixed harness with `drop_block`)
- the token usage
- the two drop counts

Only Arms 2 and 3 are run with `drop_block`, the setting under which an edited history loses later reasoning instead of failing on models such as Claude Fable 5.2. Arm 1 reuses an existing score with no new run. Count distinct dropped `thinking` blocks per conversation, because one stale block reappears on every later request that replays it.